A data engineer's company runs its workloads on AWS, and he has been asked to use Claude Code through Amazon Bedrock. A colleague sent him a page of handwritten setup notes, but he cannot tell which step comes first or whether his credentials are even valid.

He can put the notes aside and use the interactive Bedrock setup wizard, which arrived in Claude Code 2.1.92 on April 4, 2026. The entry point is the login screen, where he selects "3rd-party platform". The wizard then leads him through four stages: AWS authentication, region configuration, credential verification and model pinning. The verification stage answers his question about the credentials. Running `claude --version` shows whether his installed version is 2.1.92 or later.